Rosa volunteers for a community radio station and is building a GTK window that shows remote guests. Each new picture is ready in memory, and she wants the window refreshed from the program's main thread.

The Zoom plugin's Video SDK Linux guide, in Anthropic's knowledge-work-plugins repository, shows this in its GTK renderer, `GtkVideoRenderer`. Inside `onRawDataFrameReceived`, the method that receives each raw YUV420 frame from Zoom, the example first converts the frame to RGB. It then triggers the redraw on the main thread by passing a small callback to `g_idle_add`. That callback calls `gtk_widget_queue_draw` on the drawing area, which arrives as `user_data`, and returns `G_SOURCE_REMOVE`.

```cpp
// Trigger redraw on main thread
g_idle_add([](gpointer user_data) {
    gtk_widget_queue_draw((GtkWidget*)user_data);
    return G_SOURCE_REMOVE;
}, drawing_area_);
```

The example runs this after every converted frame, and the painting itself happens in the separate handler connected to the drawing area's `"draw"` signal.